**The secret does more than authenticate**

Authentication is one use of the per-session secret on a claimed work item in self-hosted Claude Managed Agents (beta). A worker also cannot mount memory stores without it. For a sandbox that receives the secret and no environment key, the two uses come with separate version floors on the `ant` CLI. Running a session that way takes 1.32.0 or later. Adding memory stores to that setup raises the requirement to `ant` CLI 1.33.0 or later.